A help-desk technician at a university receives a ticket from a research programmer. The screenshot shows the Claude Code CLI, configured for Microsoft Foundry, with a message in this form:

```
The model <model> is not available on your foundry deployment
```

In the screenshot, a model name appears where `<model>` stands. The programmer asks whether the account has been cut off.

This message can mean something narrower. The model name that Claude Code sent may not match any deployment in the Microsoft Foundry resource. A deployment is a Claude model created in that resource under a chosen name.

The technician compares the name in the message with the resource's deployment names. If they differ, there are two remedies. The programmer can set the model, or pin it through a variable such as `ANTHROPIC_DEFAULT_OPUS_MODEL`, to an existing deployment's name. Otherwise, someone with permission creates the missing deployment.